Routines in Claude Code on the web began handling a missing GitHub connection differently in the 2.1.274 release of September 17, 2026. With the owner's connection missing, a routine skipped the run and retried for up to 72 hours, where before it was switched off at the first failed check. The routine's on-hold notice changed too. For a paused subscription, it began telling the user to turn the routine back on themselves and stopped promising an automatic resume.